`monitoring/prometheus-alerts.yaml`, a file in the archive of your self-hosted Claude Managed Agents release, contains the `CMAScheduledRunsMissed` rule. That rule alerts you when a run of a scheduled deployment (an agent run at set times) starts no session. It needs data to work on, so send your server's metrics to Prometheus before loading it. Once the alert fires, search the server's log for `deployment_id` to identify the scheduled deployment involved.